Gardeners ask a seed catalog's app about soil, pests, and plant varieties, and each question triggers a researched write-up on a thin budget. The developer wants a low price and few blank results. Claude Sonnet 5.5 at `high` effort is a sensible first candidate. In Anthropic's November 3, 2026 runs on a 50-task subset of DeepResearch Bench II, a research-agent benchmark, it was the cheapest setting: $1.11 USD per task over all 50 tasks and $1.13 USD over the 44 fully graded ones, counting model tokens only.

Its score was nearly the same either way, 57.2% on the 44 and 56.8% on all 50, where stopped attempts count as 0. It answered the four biology tasks in every run. One attempt on another task was stopped by a safety check that Anthropic adds to its own evaluations.